A learner who wants to practice a concept, apply it to real numbers and see what to study next does not need three separate sessions. One diagnostic conversation can yield an interactive lesson aimed at the misconception that was uncovered, a workbook that puts the concept to work on data the learner attached, and a concept map pointing ahead to neighboring ideas. The model that delivers this set of three in Claude is Claude Opus 5.5.